Writing new code for every task costs time and leaves room for mistakes. Running a script that was tested beforehand avoids much of that, with fewer errors and results that stay consistent. Claude gets access to such proven, pre-tested helper scripts through Claude Skills, which bundle working code alongside instructions and resources so that Claude can apply an existing solution right away.